`tools` on a returned Managed Agents agent object is an array whose entries are the agent toolset (`type: "agent_toolset_20260401"`), MCP toolsets or custom tools. The agent toolset has a `configs` array of per-tool entries for tools such as `bash`, `edit`, `read` and `write`. Each entry has `type`, `name`, a boolean `enabled` and a `permission_policy` of always allow, always ask or auto. The object comes from the Claude API's `POST /v1/agents` (beta, `anthropic-beta: managed-agents-2026-04-01`). This entry omits `permission_policy`:

```json
{"type": "bash", "name": "bash", "enabled": true}
```